`"allowed_callers": ["direct"]`, set on the Claude Platform web fetch tool, turns off dynamic filtering, the step where Claude filters fetched content with code. This matters for Zero Data Retention (ZDR). Web fetch is ZDR eligible, with restrictions for Covered Models, but `web_fetch_20260209` and later versions are by default not eligible for Legacy ZDR or EFS ZDR because they filter dynamically.

```json
{"type": "web_fetch_20260318", "name": "web_fetch", "allowed_callers": ["direct"]}
```

Fetched content comes back in the API response. Website publishers might retain request data, such as fetched URLs and request metadata, under their own policies.